To look up one particular resource or data source for managing Anthropic objects in Terraform, such as `anthropic_workspace`, a user can turn to the Terraform Registry, where each of them has its own reference page. A reader who wants the complete documentation goes to platform.claude.com/docs/en/cli-sdks-libraries/sdks/terraform instead. Both locations cover the Anthropic Terraform provider from the anthropics/terraform-provider-anthropic repository.